Priya manages facilities for a mid-sized office and is building a small Zoom chatbot that posts room-repair notices as message cards. She wants a colleague to tap a button on a notice and have her server find out about it, but she is unsure how a tap inside a chat reaches her code at all.

The button-actions example in the team-chat skill of the Zoom plugin, part of Anthropic's knowledge-work-plugins repository on GitHub, answers this directly. With the Zoom Chatbot API, buttons in message cards send a webhook when clicked. A webhook is a request that Zoom sends to the app's own endpoint, so the click arrives at Priya's server as an incoming call. Zoom delivers it as `interactive_message_actions`. Her job is to give each button a unique `value` when she sends the card and to write a webhook handler that acts on that `value`.